**Case study: two Kubernetes clusters, one public and one air-gapped**

A logistics company runs route-planning jobs on two clusters and wants both to call the Claude API through Workload Identity Federation (WIF), which trades a signed JWT from the company's own identity provider for a short-lived Anthropic access token.

*What both clusters share.* Whoever configures federation must hold the admin role in the Anthropic organization. Each job must also be able to get an identity token from an OpenID Connect (OIDC) provider, and on Kubernetes that token is already there as a projected service-account token. Other platforms have equivalents: the metadata server on Google Cloud, the Instance Metadata Service (IMDS) on Azure, and the OIDC endpoint in GitHub Actions.

*The tile.* In the Claude Console's **Connect workload** wizard, the admin picks Kubernetes, which prefills the issuer URL pattern and the match fields that Kubernetes JWTs support. GitHub Actions, AWS, Google Cloud and Microsoft Entra ID have tiles too. A standards-compliant provider without one, such as SPIFFE or Okta, goes under **Custom OIDC**.

*Where they differ.* Anthropic checks JWT signatures against the provider's public keys, the JWKS. The public cluster has a JWKS endpoint that Anthropic can reach, so the admin enters its URLs and selects **Verify issuer**. That step is optional and is a dry run: it shows whether Anthropic can fetch and parse the JWKS before the wizard has created anything, so a mistyped or unreachable URL surfaces early.

The air-gapped cluster exposes no reachable endpoint, and it can still federate. Its operators export the JWKS document, and the admin pastes it in place of an endpoint.